**My raw HTTP client puts `managed-agents-2026-04-01` on every Managed Agents call. For memory versions I added the memory header too, and now I get a 400. Why?**

Sending both headers is the cause. Memory version endpoints in Claude Managed Agents (beta), which expose the per-mutation snapshots of a store's memories, live under `/v1/memory_stores/...`. Memory store endpoints use `agent-memory-2026-07-22` in place of `managed-agents-2026-04-01`, and a memory store request carrying both returns a 400. Send only this one:

```
anthropic-beta: agent-memory-2026-07-22
```

Have your client choose the header per resource: `managed-agents-2026-04-01` for agents, environments, sessions, vaults, deployments and deployment runs, and the memory header for memory stores. The Python and TypeScript SDKs set the right one for you on `client.beta.memory_stores.*` calls.